**My browser agent has a URL allowlist. Is that enough to keep it off other sites?**

*I passed `url_policy` to the browser toolset in the Anthropic Python SDK, so I figured Claude's browser can't touch anything outside my list. Right?*

Not quite. In the SDK browser toolset (beta, Python and TypeScript), the URL policy is a function that sees one thing: the URL given in a `navigate` call. Several kinds of traffic never pass through it. Claude can click a link or submit a form, a server can redirect, and an allowed page can load an image or a script from somewhere else. Any of these can reach a host your policy would have refused. Block those hosts with egress rules, meaning outbound network restrictions on the container that runs the browser.